**Does a Go, Ruby or PHP service get Claude traces?**

A service written in Go, Ruby, PHP, Java, C#, TypeScript, or Python can get spans from the Claude SDK for that language. Spans from the API are a separate source, which a team sets up by adding an OpenTelemetry destination in the Claude Console. With these spans, Claude Managed Agents sessions and Messages API requests can be traced in the observability platform the team already runs. The feature behind this is OpenTelemetry export, released as a beta on October 14, 2026.